In the beta Sign in with Claude service, `invalid_grant` returned on a token refresh is the cue for an app to mark that user as signed out. The error matters because Anthropic tells the app nothing when a sign-in connection ends. A sign-in connection is the record of the lasting link between the app and the user's Claude account, and it lets the app get new ID tokens without another sign-in. Endpoints, parameters and behavior can change while the service is in beta.